Uploading an unzipped plugin folder to a Claude Enterprise organization from Python works only if each file keeps its location, such as `.claude-plugin/plugin.json`. The Anthropic Python SDK sends a plain file object under nothing but its base name, so pair every file with its path in a `(filename, file)` tuple when calling the Plugins API method `client.organization.plugins.create()`.

```python
import anthropic

client = anthropic.Anthropic()

with (
    open(".claude-plugin/plugin.json", "rb") as manifest,
    open("skills/account-research/SKILL.md", "rb") as skill_md,
):
    files = [
        (".claude-plugin/plugin.json", manifest),
        ("skills/account-research/SKILL.md", skill_md),
    ]
    plugin = client.organization.plugins.create(
        files=files,
        marketplace_id="marketplace_01Lp8uM5qS1yG6tV3aW4kQ7r",
    )
```